Before a board discussion, a chief technology officer wants to know whether a candidate acquisition supplies something his company lacks and what the candidate's systems are built on. In the Corporate Development (Corp Dev) tear sheet from S&P Global's plugin, that falls under Technology / Product Complement, one of the three Strategic Fit Analysis buckets. It covers three questions: whether the target fills a gap in the acquirer's portfolio, what the target's tech stack looks like, and who its technology vendors are. One case gets a specific instruction. If the target is already using the acquirer's technology, the skill tells Claude to explain why that is a strong integration signal. As with the other buckets, the answer is written as reasoning, not as a list of vendor names.